Ingrid is debugging an experimental language server inside a Claude Code plugin. Each time it crashes it comes back up, and she wants it to stay down while she investigates.

Two optional fields under `lspServers` in the plugin manifest, `.claude-plugin/plugin.json`, govern restarts. `restartOnCrash` defaults to `true`; setting it to `false` leaves a crashed server stopped. The same field decides whether the server restarts after a startup timeout, which happens when it exceeds a configured `startupTimeout`.

```json
{
  "lspServers": {
    "proto": {
      "command": "proto-ls",
      "extensionToLanguage": { ".proto": "proto" },
      "restartOnCrash": false
    }
  }
}
```

For the version her teammates install, Ingrid wants recovery with a limit. She removes that line and adds `"maxRestarts": 3`. `maxRestarts` sets the number of restart attempts before Claude Code gives up, and it accepts zero or more.